**Changing models, searching the web, and finding connectors in Docs, Sheets, and Slides**

To have Claude look something up online while you work in a Google Doc, Sheet, or Slides deck, switch on "Search the web", because it starts turned off. To use a different Claude model for the conversation, open the model picker. To reach a connector your organization has enabled in Claude, open the + menu. A connector that has not been added yet must be set up at claude.ai. All three controls belong to the sidebar of Claude for Google Workspace, which is a beta extension.